**Q: I came across something called S&P Global - Adaptive Retrieval in the Claude marketplace. What is it actually for?**

S&P Global - Adaptive Retrieval is a plugin listed in the Claude marketplace, and its tagline is "Flexible data access for complex workflows." According to its listing, it is designed for open-ended, complex workflows where the data path isn't predefined. In practice, that describes work in which you don't know at the outset which S&P Global data source holds the answer or which queries will be needed to reach it. The plugin is aimed at that situation: you describe what you need in natural language, and the system works out where in S&P Global's data to look.